A travel-booking site has a Go backend that should relay its itinerary agent's activity to the browser as it happens. Copying from a colleague's Python prototype, the developer typed `Stream` on the events resource, and the build failed because that method does not exist.

Claude Managed Agents (beta) handles this through session events, which have three methods. The streaming one is named differently in Go:

| Python / TypeScript | Go |
| --- | --- |
| `client.beta.sessions.events.list` | `client.Beta.Sessions.Events.List` |
| `client.beta.sessions.events.send` | `client.Beta.Sessions.Events.Send` |
| `client.beta.sessions.events.stream` | `client.Beta.Sessions.Events.StreamEvents` |

The Go method is `StreamEvents`, not `Stream`, so renaming the call removes that error. The same backend sends events into the session with `Send` and fetches a listing of the session's events with `List`.